A language tutor records her online lessons and wants an inventory of them, including a few she thinks she moved to the trash by mistake.

The Zoom plugin in anthropics/knowledge-work-plugins covers this with `recordings_list` on the main Zoom MCP server, which lists a user's cloud recordings under the verified scope `cloud_recording:read:list_user_recordings`. The required `userId` commonly accepts `me` with user OAuth. Setting the boolean `trash` includes trashed recordings:

```json
{ "userId": "me", "trash": true, "page_size": 30 }
```

The other optional parameters are `from` and `to` for start and end dates, the integer `meeting_id` to filter by meeting number, `trash_type` for a trash filter category, `mc` as an additional recording filter flag, and `next_page_token` for paging. Here `page_size` defaults to 30, with a maximum of 300.